A garden retailer takes on seasonal staff each spring to answer its order line. Ingrid, the systems administrator, needs to add them, see who is assigned, and take people off again, either one at a time or all together.

Zoom Phone API call queue members are managed under one path. The Phone reference in the partner-built Zoom plugin, part of Anthropic's knowledge-work-plugins repository, lists four operations:

```
GET    /phone/call_queues/{callQueueId}/members              listCallQueueMembers
POST   /phone/call_queues/{callQueueId}/members              addMembersToCallQueue
DELETE /phone/call_queues/{callQueueId}/members              unassignAllMembers
DELETE /phone/call_queues/{callQueueId}/members/{memberId}   unassignMemberFromCallQueue
```

GET lists the members and POST adds them. The two DELETE requests differ only in the last path segment. Without a `memberId`, the request is `unassignAllMembers` and unassigns every member of the queue. When one temp leaves early, Ingrid includes that person's `memberId`, which makes the request `unassignMemberFromCallQueue`.